**Recognizing a citation that points to your search results**

An application rendering footnotes from a Claude Messages API response needs to know which document was cited, what text, and where. For content supplied as `search_result` blocks with citations enabled, each citation answers all three. The document is named by `source` and `title`. The text is in `cited_text`. The location comes from `search_result_index`, which picks the result, together with `start_block_index` and `end_block_index`, which pick the blocks inside it. Code can identify these citations by their `type`, which is always the string `"search_result_location"`.